# Drift Patterns and Defensive Design in Zoom Contact Center Integrations

The Contact Center skill of the partner-built Zoom plugin, found in Anthropic's knowledge-work-plugins GitHub repository, has a versioning reference that covers both what tends to go wrong across Zoom SDK versions and how to write code that copes. The two lists below set the problems beside the recommended habits.

| Known drift pattern | What differs |
|---|---|
| API shape drift | The docs and the generated references describe an API differently |
| Legacy snippets | Sample code shows old method signatures |
| Event differences | Naming or style of events varies between product surfaces |
| Deprecated callbacks | They are kept for backward compatibility but replaced in newer signatures |

| Defensive practice | What the developer does |
|---|---|
| Feature detection | Confirms that a method or event is available before calling it |
| Adapters | Keeps a layer between the application's domain model and the SDK payloads |
| Care with optional fields | Avoids hard-coding assumptions about them |

The first table lists ways in which documentation, examples and signatures can be inconsistent or out of date. The second lists design choices inside the application that reduce its dependence on any one description of the SDK.

A concrete deprecation appears on iOS. The reference marks `onService:error:detail:` as deprecated and tells developers to prefer `onService:error:detail:description:`. A developer comparing the two signatures will see that the preferred one carries an extra `description:` part.